Before rolling out Anthropic's Operations plugin, which lives in the knowledge-work-plugins repository, a chief of staff wants a checklist of every kind of software the plugin can be hooked up to, so that she can ask each department what it uses.

Her checklist has eight rows, because the plugin defines eight connector categories. Each category has a placeholder, a token beginning with two tildes that the plugin's files use in place of whatever tool the user connects:

- Calendar: `~~calendar`
- Chat: `~~chat`
- Email: `~~email`
- ITSM: `~~ITSM`
- Knowledge base: `~~knowledge base`
- Project tracker: `~~project tracker`
- Procurement: `~~procurement`
- Office suite: `~~office suite`

Three of the placeholders contain a space (`~~knowledge base`, `~~project tracker` and `~~office suite`), and `~~ITSM` is written in capitals. Since the plugin describes its workflows by category, she needs only to learn which product fills each row.